`kms:ViaService` is the condition on the KMS grants that the ingest, read and maintenance roles hold on the bucket key in Anthropic's Enterprise Frontier Safeguards (EFS) CloudFormation template for a customer-held S3 bucket. It must equal `s3.${AWS::Region}.${AWS::URLSuffix}`, which means these three roles can use the key only through S3.

```yaml
Condition:
  StringEquals:
    kms:ViaService: {"Fn::Sub": "s3.${AWS::Region}.${AWS::URLSuffix}"}
```